Hana, a data engineer at a climbing-gear company, is writing a parser that loads an agent's history into a reporting table. She assumed the response would be a bare JSON array, and her code fails on the first line.

List Agent Versions, the Claude API's beta Managed Agents endpoint at `GET /v1/agents/{agent_id}/versions`, returns an object with two fields. The `data` field is an array of `BetaManagedAgentsAgent` objects, and these are the agent's versions. The `next_page` field is an optional string or null: an opaque cursor for the next page, null when no more results remain. With each item shortened, a final page looks like this:

```json
{
  "data": [
    {"id": "agent_011CZkYpogX7uDKUyvBTophP", "type": "agent", "version": 1}
  ],
  "next_page": null
}
```

Hana's parser should iterate over `data`, then check `next_page` and pass any cursor as the `page` query parameter.